**Q: EasyPost plugin for Claude: which tools handle shipments and pickups?**

Six of the tools listed for the EasyPost plugin in the Claude marketplace cover these two areas. For shipments there are `create_shipment`, `get_shipment` and `buy_shipment`. For pickups there are `create_pickup`, `buy_pickup` and `cancel_pickup`. Both groups have a create tool and a separate buy tool, and the pickup group also has one for cancelling. The plugin connects to your EasyPost account, and its listing warns that buying a label charges the payment method on that account, with Claude showing the carrier, service and price and asking for confirmation first.